**My Helm install of a Claude Platform MCP tunnel failed during setup. I expected `helm uninstall` to clean everything up, but there's still a Job sitting in the namespace. Is that a bug?**

It's intended. The setup component for MCP tunnels (research preview on Claude Platform) runs as a pre-install hook Job, and a failed Job is kept so that you can inspect it:

```bash
kubectl logs job/mcp-tunnel-setup -n mcp-tunnel
```

Because Helm doesn't manage hook resources, deleting the Job is up to you. Run both of these commands before you retry the install:

```bash
helm uninstall mcp-tunnel -n mcp-tunnel
kubectl -n mcp-tunnel delete job mcp-tunnel-setup
```

Read the logs first, while the Job still exists.